**Container ID on resuming requests**

The container ID identifies the `container` that a Claude API response may return. In Resumable Messages (beta), it becomes part of what a resuming request carries: whenever a response in the turn returned a `container`, send its ID together with `resumption.token`. Turns in which no response returned one need no ID. An application that plans to resume later should store the latest container ID next to the request, the complete blocks and the last token.